**Anthropic supplies the desktop once I enable computer use, right?**

*I figured adding `{"type": "computer_toolset_20260801"}` to `tools` would be the whole job.*

It isn't. The computer use tool is a client toolset, meaning your application runs every call in an environment you control. That has to be a sandboxed computing environment where Claude can safely interact with applications and the web, and it has five parts:

1. A virtual display, which renders the desktop.
2. A desktop environment, which provides the graphical interface.
3. Applications for Claude to work with.
4. Tool implementations, which turn Claude's requests into real operations.
5. An agent loop, which carries actions to the environment and results back to Claude.

The `tools` entry only tells Claude which member tools, such as `screenshot` and `left_click`, it can call.